**Q: Checking my understanding: with a Zoom Video SDK virtual mic on Windows, I don't construct the audio sender myself, and the SDK hands it to me?**

Correct. In the `VirtualMic` example from the Zoom plugin in Anthropic's knowledge-work-plugins repository, the SDK passes an `IZoomVideoSDKAudioSender*` into `onMicInitialize`, and the class stores it in the member `m_sender`. When `onMicUninitialized` fires, the class resets that pointer to `nullptr`:

```cpp
void VirtualMic::onMicInitialize(IZoomVideoSDKAudioSender* sender) {
    std::cout << "VirtualMic initialized" << std::endl;
    m_sender = sender;
}

void VirtualMic::onMicUninitialized() {
    std::cout << "VirtualMic uninitialized" << std::endl;
    m_sender = nullptr;
}
```

The constructor also starts `m_sender` at `nullptr`. The loop that sends audio runs under `while (m_sending && m_sender)`, so it continues only while a sender is stored.